Claude Tag's abilities in a channel's tool connection depend on the access and permissions the admin gives it there. In an on-call channel, those permissions settle how a rollback is carried out. Either Claude runs the runbook's rollback step itself, through the channel's deploy connection and after the on-call engineer approves, or it writes the step out for a person to run.